**`mcp-client-2026-11-21` beta header (Anthropic C# SDK)**

`mcp-client-2026-11-21` is the MCP (Model Context Protocol) beta header that goes with images in MCP tool results, and it is sent in place of earlier MCP beta headers. The Anthropic C# SDK added support for these images in version 13.23.0 on 2026-12-18. With that release, each item in the content of an `mcp_tool_result` became either a text block or an image block in the beta types. Code written on the assumption that every item is text needs to check each item's type.